**Q: We run Claude on Amazon Bedrock and Google Vertex AI. Do we get the full OpenTelemetry tracing?**

You get half of it. The spans that the Claude SDK emits inside your process are available on the Claude API, Amazon Bedrock, Google Vertex AI and Microsoft Foundry. They cover each request the SDK sends and each tool its tool-runner helper executes.

The server-side spans are limited to the Claude API. Those describe what happens within a request on Anthropic's side, including model runs, server-side tools such as `web_search`, context compactions and Managed Agents turns. Traffic on Bedrock, Vertex AI or Foundry won't produce them. Both SDK and API spans were in beta as of October 13, 2026.